**Q: My first stream on a Claude Managed Agents session had a special Guzzle client. Can the reconnect path in PHP drop that and use the SDK's defaults?**

No, the reopened stream needs it too. The session event stream is open-ended, and PHP's default buffered PSR-18 HTTP client never returns on it. Create a Guzzle client in streaming mode and pass it as the `transporter` request option on the reconnecting `streamStream()` call:

```php
$streamingClient = new GuzzleHttp\Client(['stream' => true]);

$stream = $client->beta->sessions->events->streamStream(
    $session->id,
    requestOptions: ['transporter' => $streamingClient],
);
```

Only `streamStream()` calls need this transporter. The `events->list()` call that reads history and the `events->send()` calls keep the default client. Guzzle is installed with the SDK via `composer require "anthropic-ai/sdk" "guzzlehttp/guzzle"`.